A knitting-pattern helper written in Python calls Claude on Google-operated Vertex AI. Its maintainer wants the Claude API's request format while keeping Google credentials, and she needs an order of work.

The destination is Claude Models on Google Cloud (Anthropic managed), which Anthropic operates. Data-location needs get checked first, because Vertex AI's regional and multi-region endpoints have no equivalent there and the location stays `global`. Then:

1. Complete the first-time setup: a Marketplace subscription, two services to enable and an Anthropic organization.
2. Grant `roles/claude.user` to the calling identity.
3. Replace `AnthropicVertex` with the beta client, and set the project and workspace ID.
4. In older model IDs, change the `@` before the date to a hyphen.

```python
from anthropic import AnthropicGoogleCloud

client = AnthropicGoogleCloud(
    project="knit-helper",
    workspace_id="wrkspc_...",
)
```

For US-only inference, each request sets `inference_geo: "us"`.